# Walk-Through: An Oncology Referral in Banner Health's BannerWise

This walk-through follows a complex referral through chart preparation with BannerWise, Banner Health's enterprise AI platform built on Claude Sonnet 4.5, as described in Anthropic's case study of Banner.

1. **The records arrive.** A referral from another clinic brings lab results, imaging reports, treatment histories and consultation notes, which must be reviewed to create a history of present illness. Dr. Gary Walker, Chief of the Division of Radiation Oncology at Banner MD Anderson Cancer Center, said extreme cases can reach 100, 200 or 300 pages.

2. **BannerWise reviews them.** It accepts PDF documents from referring clinics as well as notes from within Banner's own system.

3. **Quality checks run.** Built-in checks catch inconsistencies such as mismatched dates of birth or another patient's records inadvertently included in the file. In one case the system flagged a date of birth discrepancy buried in documentation, "something that no human would ever catch," according to Walker.

4. **A summary is produced.** Physicians and medical scribes get an account of the patient's oncology journey, treatment history and current status. The case study says this moved oncology chart preparation from after-hours labor to an efficient in-clinic process.

Staff are not replaced in this workflow, and Walker called the system a "workforce amplifier."

At the time of the case study, Banner was extending chart preparation to neurology, cardiology, infectious disease and other specialties, and was developing an automation agent with Anthropic technology to streamline the workflow. It was also exploring Claude Code for software development and planned applications in supply chain management, revenue cycle operations and customer experience centers.